"Set benchmarks for the progress that matters to you" is a part of AI Fluency for Scientists (beta) on Claude Academy. It holds that the public scores of new models say little about one's own work. It gives a repeatable way to measure whether AI is getting better at the tasks the learner cares about, and to decide in advance what to do when it is. Learners finish with their own benchmark, which tells in minutes whether a new model is better at their work.